Late on a Sunday, Kwame has a text editor open beside claude.ai and is copying instructions out piece by piece. He manages a community theater, and the rehearsal-scheduling helper that Claude assembled for him is something he'd like in Anthropic's directory. Rebuilding the files manually seemed like the only way to get them onto his laptop.

Claude can produce the files for him. The helper is a plugin (skills, commands, and connectors in one package) made with **Create with Claude**. Kwame returns to the conversation where Claude made it and asks for it with these words:

```text
as a plugin folder I can push to GitHub for the directory
```

Claude produces a zip, which he downloads. That folder, once he has checked its contents and filled in the placeholders, is what goes to a public GitHub repository for submission to the directory.